# Design note: planning a tag scheme for Claude projects

Project tags are in beta on Claude Enterprise plans and group project spend by an organization's own codes. A few of their rules constrain the design and are best settled before the first tag exists.

**One value per tag.** A tag is a reporting category (`cost_code`, `client_matter`) and a value is the code inside it (`CC-1042`). Since a project holds a single value for each tag, separate dimensions need separate tags, up to the limit of 16 per project.

**Names are final.** An Owner creates a tag through "Create tag," and the name, lowercase and free of spaces, cannot be edited afterwards.

**Open or closed values.** Under Allowed values, "Any value" lets users enter their own codes, while "Predefined values only" restricts them to a list. The list is typed one value per line under Values or loaded from a one-column CSV whose header is `value`. It can be extended from the Project tags page with "Add values" or "Import CSV."

**Required or optional.** The "Required" toggle makes users set a value on new projects created on the web. Existing projects are unaffected.

**What can be automated.** The Admin API, also in beta with paths and names subject to change, can add values to a tag's list, list tags, and set a project's tags. It cannot create tags or projects or archive values, so tag creation stays a manual Owner task. The integration's key comes from the Primary Owner, in Organization settings > Organization > API, with the `read:project_tags` and `write:project_tags` scopes.

**Visibility.** Names and values are shown to everyone in the organization and should hold nothing sensitive.